A developer at a hiking-trail conditions app was handed a service account key that covers the whole organization. Terraform won't create her trail-report agent with it, and she is about to request a different key.

One added line may be enough. On the Claude API, a personal or service account key scoped to the organization can't manage Claude Managed Agents resources through the Anthropic Terraform provider, unless the provider block sets `workspace_id`:

```hcl
provider "anthropic" {
  organization_id = "00000000-0000-0000-0000-000000000000"
  workspace_id    = "wrkspc_00000000000000000000000"
}
```

The key then acts in the named workspace. If it can't use that workspace, the provider stops with an error. To manage workspaces with such a key, its user or service account needs the admin organization role. The key also can't manage service accounts, workspace service accounts or federation resources.